A developer may prefer to direct Claude Code from a browser yet still want every command to run, and every file to remain, on their own computer. The feature for that combination is Remote Control. The browser's web UI is the control surface, and the developer's machine is where Claude edits files and executes code. Remote Control counts both as one of Claude Code's four execution environments and as one of its interfaces.